An MCP server used with Claude Managed Agents workload authorization grants (beta, by request) has three requirements. It must implement MCP authorization, it must use the streamable HTTP transport, and it must have a public `https` URL on the default port. A workload authorization grant is the short-lived JWT that Anthropic exchanges at your OAuth authorization server for an access token to that MCP server.